**Q: New to this. While reading about Enterprise Frontier Safeguards I keep seeing "Access Transparency." What is it, can we try it and back out, and how do I tell where it's already enabled?**

Access Transparency keeps a record of Anthropic personnel access to the data that it covers. On Claude Platform, turning on Enterprise Frontier Safeguards (EFS, in beta) for a workspace is one of the actions that enables it for that workspace.

A trial run isn't possible, because once Access Transparency is on, you can't turn it off. Treat enabling it as a permanent choice. To learn which of your organizations and workspaces already have it, ask your Anthropic account team.